The prerequisites for an MCP tunnel deployment on Claude Platform (research preview) begin with a deployment target, either a Kubernetes cluster or a VM with Docker and Docker Compose. You also need the tunnel itself and a way for your stack, meaning cloudflared and the proxy, to authenticate to the Tunnels API. At least one Model Context Protocol (MCP) server must be running in your private network, and the required outbound connectivity must be available.